The Mobbin connector is an entry in the Claude marketplace that links Mobbin with Claude. Mobbin is a platform of design references for mobile apps, web apps and websites. The listing's stated reason for connecting the two is to let users better research and explore UI (user interface) and UX (user experience) design ideas. The listing page carries an "Add to Claude" link.